**Why a copied scheduled task keeps waiting for approval**

A scheduled run that stops at every approval after a change of third-party configuration probably lost its permission mode on the way. Setting the mode again ends the waiting. In Claude Desktop on third-party (3P), the automatic copy of earlier third-party sessions assigns a mode only to tasks that used **Auto** or bypass permissions mode, and it puts both on **Auto** when that mode is available in the app.